Three engineers at a car-rental company each try the same read of Claude's permitted networks and get three different statuses: 401, 403 and 404. The URL is correct in every case.

On the Admin API's IP allowlist endpoints (beta), each status points to a different cause.

* **401:** The credential is missing, invalid, scoped to a workspace, or created for a parent organization and not in one of its organizations.
* **403:** The Enterprise Admin API key lacks the scope, or the linked account's role can't manage the allowlist.
* **404:** The header `anthropic-beta: admin-ip-allowlist-2026-10-22` is missing, the access token lacks `org:admin`, or the credential doesn't match the organization type. Individual Claude Console accounts and organizations that can't use these endpoints get 404 too.

If a 404 persists with the header and a suitable credential, Anthropic support is the next step.